**Sorting an agent's actions into three kinds that need approval**

An escape-room booking site's developer listed only deletions as things her Claude Opus 4.6 agent must ask about. She then realizes that rewriting git history or commenting on a pull request would pass unasked.

Claude Opus 4.6, left without guidance, might take actions that are difficult to reverse or that affect shared systems. Anthropic's sample prompt for confirming risky actions names three groups, which she can add to her own:

```text
Examples of actions that warrant confirmation:
- Destructive operations: deleting files or branches, dropping database tables, rm -rf
- Hard to reverse operations: git push --force, git reset --hard, amending published commits
- Operations visible to others: pushing code, commenting on PRs/issues, sending
messages, modifying shared infrastructure
```

Her original list covered part of the first group. History rewrites fall under the second, and pull request comments under the third.